**`fallback-refusal-middleware`**

`fallback-refusal-middleware` is the tag that the Anthropic Python SDK began attaching to requests from its refusal-fallback middleware in version 0.111.0, released on 2026-06-18. Fallback support grew again in version 0.120.0 (2026-07-24), which expanded the client-side fallback credit token types and added a default option for server-side fallbacks.